Asked by her finance partner for before-and-after evidence that AI-assisted review speeds up publishing, a conference marketer looks for a real example with numbers. Nicole Judson, Influencer Marketing Manager at Miro, supplied one in a Q&A with Anthropic. At Miro's Canvas 2025 event, 64% of influencer content was live within 48 hours. Across Miro's three Canvas 2026 events, after implementing Claude Cowork, the average was 99%. Judson said Cowork "was central to making review fast enough to hit that window." She noted that she was also on the ground with influencers and managing logistics at each event, so keeping up with review volume without Cowork would have been a serious lift. The marketer should present the figures as Judson's report, comparing one event with a three-event average.